Someone who wants to explore content held in Tableau, generate a new Tableau workbook or modify an existing one can find a plugin for those tasks in the Claude marketplace. The exploring and the workbook changes go through the hosted Tableau MCP server. This plugin is listed under the name Tableau, at claude.com/marketplace/plugins/tableau.